**Tidy code that deletes too early**

At a bakery chain, managers upload a weekly sales report and ask an agent about it. The developer's code uploads the file, sends the first question, and removes the file in a `finally` block, reasoning that the server now remembers the whole conversation.

That reasoning doesn't cover files. The agent uses message threads on the Claude API (beta, header `message-threads-2026-08-12`), where the first request sets `"thread": {"type": "create"}` and later requests send only new messages. The thread holds files by reference, meaning it points to each file and keeps no copy of its own. Every file that the conversation uses must stay available while the thread is in use, including one that appeared only in the first message.

Move the deletion out of the per-request code and run it when the manager's session is finished and the app will no longer continue that thread.